**Agreement with `report.html`**

For a hand-written hillclimb results page to show the same means as the `claude-api` skill's `report.html`, its script averages in two stages. Each case is averaged over its status-ok reps, meaning the repeated runs with an ok status, and those case values are then averaged together. Typing a number in by hand is ruled out, even one that seems known already. Every figure is calculated from `results.jsonl`, `errors.jsonl`, `vN/change.*` and `_state.json`, the last of which gives split and best.